**Detecting blocked auto-play and unmute requests in a Zoom Video SDK web app**

Blocked audio auto-play is signalled in the Zoom Video SDK for Web by `auto-play-audio-failed`, an event that has no payload. A host's request to unmute comes with a `{reason}` on `host-ask-unmute-audio`. For who is talking, `active-speaker` provides an `ActiveSpeaker[]`, and for changes in audio state, `current-audio-change` provides `{action, source?, type?}`. Together they form the audio events table in the partner-built Zoom plugin's web reference.

```typescript
const client = ZoomVideo.createClient();
client.on('auto-play-audio-failed', () => { /* auto-play blocked */ });
client.on('host-ask-unmute-audio', ({ reason }) => { /* host asks unmute */ });
client.on('active-speaker', (speakers) => { /* ActiveSpeaker[] */ });
```